**Q: Two bullet styles in the S&P Global tear-sheet skill. Which goes where?**

The docx-js helper `createBulletList(items, style)`, supplied by the tear-sheet skill in the S&P Global plugin of anthropics/financial-services, accepts either `"synthesis"` or `"informational"`. Claude is instructed to call `createBulletList(items, "synthesis")` for earnings highlights, strategic fit, integration considerations and conversation starters. Relationship entries use `createBulletList(items, "informational")` instead.

Both styles print the same `•` character. They differ in indentation, with a hanging indent only for synthesis bullets:

```javascript
const indent =
  style === "synthesis"
    ? { left: 360, hanging: 180 }   // 360 DXA left, hanging indent for bullet
    : { left: 180 };                 // 180 DXA, no hanging
```

If no style is passed, the function defaults to `"synthesis"`.